Error handling that watches only for `400` with `cmek_key_network_blocked` or `cmek_key_disabled` misses one way Plugins API calls can fail when the customer-managed encryption key of a Claude Enterprise organization is unavailable. Listing or reading plugins, downloading an archive, uploading, switching the served version, or deleting a plugin may also end with HTTP `503`.